**Q: I'm new to this. How do I start the whole upgrade with the UI5 Modernization plugin, and does my project need anything beforehand?**

Run this command:

```
/modernize-ui5-app
```

It launches the UI5 Modernization plugin's full end-to-end modernization workflow across all five phases. Two requirements apply: you need a UI5 project with a `ui5.yaml` file, and your git working directory must be clean, meaning it has no uncommitted changes. The workflow upgrades a SAPUI5 or OpenUI5 app to manifest version 2.0.0 with a minimum framework version of 1.136.0, commits each phase separately for easy rollback, and ends with a report documenting any issues that require manual attention.